After moving a bakery-franchise feedback classifier from Claude Sonnet 5 to Claude Sonnet 5.5, a developer notices that reusing stored context saves a bigger share than before and credits the newer model's behavior. On Anthropic's 20-issue triage job, price explains the rise. Prompt caching saved 86% on Claude Sonnet 5.5 (86% to 87% across three sessions with the 5-minute cache and no pauses) at list prices as of October 12, 2026, where a cache read costs $0.10 USD per million tokens. Claude Sonnet 5 saved 83%. At Claude Sonnet 5.5's launch cache-read price of $0.20 USD per million tokens, its saving is 82%. Cache-read prices differ by model and have changed, so the developer should compute savings with the current price for the specific model rather than carry over an older figure.